**Q: We keep our Claude Tag Bundle's repository list in a config file and resend it nightly. What could go wrong if a name in it is out of date?**

You could give Claude access to a different repository. When Update Bundle Repositories in the Claude Tag API (beta, Claude Enterprise only) accepts a former name that something else has taken, it grants access to whatever now holds the name. It also removes a renamed repository or GitHub organization that you left out.

Suppose `acme/api` became `acme/api-v1`, another repository took `acme/api`, and the list changed afterward, so the Bundle stores the new name. If you're allowed to add the newcomer, sending `["acme/api"]` grants it and drops `acme/api-v1`. Read the current list before each update.